Deferring to the maintainer's judgment is the last of Anthropic's six rules for submitting vulnerability reports in "Preparing your security program for AI-accelerated offense." If a maintainer declines a report, Anthropic advises the reporter to make peace with that decision. The stated reason is that "The goodwill from being easy to work with is worth more than winning an argument over one bug."